# How to install Claude for Excel for yourself

These steps are for an individual user who wants the Claude add-in in Excel without waiting for an admin deployment. Claude for Excel is generally available on the Pro, Max, Team, and Enterprise plans.

## Check your version of Excel

The add-in runs on these builds:

| Where you use Excel | Requirement |
|---|---|
| Web | Excel on the web |
| Windows | A Microsoft 365 subscription, build 16.0.13127.20296 or later |
| Mac | Version 16.46 or later, build 21011600 or later, on macOS 13.3 or later |

A Mac has two things to check: the Excel version and the operating system. If the Mac runs a macOS version earlier than 13.3, use Excel on the web in a current browser.

## Install and sign in

1. Go to Microsoft AppSource and open the listing named "Claude for Microsoft 365". Its address is https://marketplace.microsoft.com/en-us/product/office/WA200010725?tab=Overview.
2. Select "Get it now" to install the add-in.
3. Open Excel and activate the add-in.
4. Sign in with your Claude account.

Note that the listing carries the Microsoft 365 name rather than the name Claude for Excel.

## A known problem on Windows

Following the September and October 2026 Microsoft 365 updates on Windows, some users found their chat history and uploaded skills missing from the Claude add-in. Anthropic is working with Microsoft on a solution.